Kwame is a technical writer asked to fix the one-line summary of his team's Claude Code plugin. The draft runs on for several sentences about internals.

That summary is the `description` field in `plugin.json`, the plugin's manifest: a string that briefly explains the plugin's purpose and functionality, with 50-200 characters recommended. The plugin-dev manifest reference advises focusing on what the plugin does rather than how, using active voice, mentioning key features or benefits, and staying under 200 characters for marketplace display. Its sample value is:

```json
{
  "description": "Automates code review workflows with style checks and automated feedback"
}
```

The reference counts "Integrates with Jira for automatic issue tracking and sprint management" as a good description and "A plugin that helps you do testing stuff" as a bad one. Kwame cuts the internals and opens with an active verb.